A product designer asked an agent to fill in a form on a test Mac, and it clicked somewhere odd. She wants to go back over the run and see the screen as the model saw it, along with the reasoning behind the click.

Anthropic's computer-use-best-practices quickstart, in the claude-quickstarts repository, includes a trajectory viewer for recorded runs:

```bash
python -m streamlit run dev_ui/trajectory_viewer/app.py
```

A browser tab opens with every run listed in the sidebar, newest first. The main pane renders the chosen run as a chat transcript. It shows user messages, assistant thinking that can be collapsed, assistant text, each tool call as a code block, and each tool result as an expanded panel with its text output and screenshot inline. The quickstart's README calls this the easiest way to inspect what the model actually saw and decided after the fact.